**`has_more` and `next_page` in the legacy usage report**

`has_more` and `next_page` drive pagination for `GET /v1/organizations/analytics/usage_report`, the Claude API's legacy Claude Enterprise token usage report (scope `read:analytics`). When a response contains `"has_more": true`, its `next_page` value, an opaque cursor, is passed as the `page` parameter with every other parameter left unchanged. A cursor can expire once the underlying data refreshes. The request then returns HTTP 410, and pagination has to restart from the first page. New integrations should use `GET /v1/organizations/analytics/usage` instead of this endpoint.